The editors at a regional news site share a text file of instructions for turning reporters' notes into a weekend events roundup. Each editor copies it into Claude, and several slightly different versions now circulate. Hana, who builds the newsroom's MCP server, would like the server itself to offer that routine.

MCP prompts serve this purpose. The Model Context Protocol (MCP) is an open standard created by Anthropic for AI applications to connect with tools and data sources, and an MCP server exposes three kinds of capability to Claude: tools, resources, and prompts. Prompts are predefined interactions for specific tasks. The weekend roundup is one specific, recurring task, so Hana defines it as a prompt on the server. The reporters' notes are data and would be resources, while creating a draft article is an action and would be a tool.